**Q: If I ask the Descript plugin for Claude to put music under my intro, will it drown out my voice once I start talking?**

It doesn't have to. The Descript plugin for Claude can add background music and sound effects, and its listing describes putting music in the intro and lowering it when speaking starts. You can ask for both in the same request. The plugin can also add stock sound effects. For a music-heavy example, the listing suggests "Make a 30-second promo from my footage, with music and b-roll."